**Checklist: before asking for Claude API limits above the Scale tier**

A coding assistant on the Scale tier keeps hitting its input tokens per minute (ITPM) limit. Work through these items in order.

- [ ] **Get the real numbers.** The Rate limits page in the Claude Console (`platform.claude.com/spending/rate-limits`) lists the organization's current limits. The Rate Limits API reads them in code and can also set workspace limits.
- [ ] **Measure only what counts.** The default ITPM limit includes `input_tokens` (tokens after the last cache breakpoint) and `cache_creation_input_tokens` (tokens written to the cache). It leaves out `cache_read_input_tokens`. The API estimates ITPM as a request starts, then corrects the estimate during the request to the input actually used.
- [ ] **List what repeats.** The assistant resends its system prompt, its tool definitions, large context documents, and the conversation history. All four suit prompt caching, which can substantially raise actual throughput while the rate limits stay where they are.
- [ ] **Check the result.** Watch the cache hit rate on the Console's Usage page (`platform.claude.com/spending/api-usage`) and tune the caching strategy from it.
- [ ] **Ask through the right channel.** Limits beyond Scale belong to the Custom tier, reached by contacting sales through the Rate limits page. An organization on Claude Platform on AWS or Claude Models on Google Cloud (Anthropic managed) looks for **Request higher limits** on the same page and uses it if it is shown. On those two platforms the page displays **Custom tier** for every organization, whatever its usage tier is.